**We don't mind users approving a Microsoft 365 write action for the job at hand in Claude Desktop, but we don't want it carrying over forever. Is there a middle ground?**

There is. Set `mcpWriteToolsAlwaysAllowEnabled` or `mcpPersistentAlwaysAllowEnabled` to `false`, and an approval of a local Microsoft 365 connector write tool is limited to one task or one Code session. Claude Desktop then also stops using an **Always allow** that a user already gave in a Code session. Set the key before devices update, since lasting approvals come with Claude Desktop 20.12914.0 or later.

Neither key adds a prompt in Auto mode or in bypass permissions mode. For a prompt on every call in those modes too, set the tool to `"ask"` in the connector entry's `toolPolicy`.